A freight-booking company calls the Claude API from services written in several languages. It wants each one to page the on-call engineer when the monthly spend cap is hit, without parsing response bodies by hand.

In the latest SDK versions, each error code has its own class or constant named after the code. For `enforced_spend_limit_reached`, the monthly spend cap code, the names are:

| SDK | Name |
|---|---|
| Python | `anthropic.EnforcedSpendLimitReachedError` |
| TypeScript | `Anthropic.EnforcedSpendLimitReachedError` |
| Ruby | `Anthropic::EnforcedSpendLimitReachedError` |
| Java | `com.anthropic.models.EnforcedSpendLimitReachedException` |
| PHP | `Anthropic\EnforcedSpendLimitReachedException` |
| C# | `Anthropic.Models.AnthropicEnforcedSpendLimitReachedException` |
| Go | `anthropic.ErrorCodeEnforcedSpendLimitReached` |
| Rust | `ErrorCode::EnforcedSpendLimitReached` |

Each service adds a branch for its language's name ahead of any broader branch. The Messages API returns this code with a 429, so a general 429 branch placed earlier would catch it first.